A courier company's Go backend already has a way to look up parcels, and the team wants Claude to trigger that lookup during support chats. So far they have been matching tool names in a `switch` statement.

The Claude Go SDK includes a tool runner (beta) that executes tools when Claude calls them. To make a function available to it, import `github.com/anthropics/anthropic-sdk-go/v2/toolrunner` and call `toolrunner.NewBetaToolFromJSONSchema` with a name, a description and a handler, in that order. Two values come back, the tool and an error, so check the error before using the tool.

```go
type TrackInput struct {
	ID string `json:"id" jsonschema:"required,description=Parcel ID"`
}

trackParcel, err := toolrunner.NewBetaToolFromJSONSchema(
	"track_parcel",
	"Look up the status of a parcel.",
	func(ctx context.Context, input TrackInput) (anthropic.BetaToolResultBlockParamContentUnion, error) {
		return anthropic.BetaToolResultBlockParamContentUnion{
			OfText: &anthropic.BetaTextBlockParam{Text: "Out for delivery"},
		}, nil
	},
)
if err != nil {
	log.Fatal(err)
}
```

The schema for the arguments is generated from `TrackInput`.